# Design note: why a Claude Code mod clears the theme only on request

Mods are Claude Code plugins with code, and they share one theme for each session. The theme covers four things: the backdrop drawn behind the conversation in the Desktop app's Code tab, the colors, the message style, and the sound. Two calls act on it, both requiring Claude Code v2.1.319 or later.

`$.theme.set` replaces those four parts of the session's theme, whichever mod set them earlier. `$.theme.clear()` removes them under the same rule. A mod that clears the theme on its own initiative can therefore wipe out another mod's work, which is why the call belongs only where the user asks for it.

A command fits that rule, because the user has to type it. This JavaScript hook handles a registered `/plain` command:

```javascript
on('command.run', { command: 'plain' }, async ($) => {
  const cleared = await $.theme.clear()
  return { text: cleared.reason }
})
```

The result of `$.theme.clear()` carries a `reason` string, and returning it as `text` tells the user what happened. The transcript prints it after the mod's name. A mod called `night-sky` produces `night-sky: the theme is cleared`.

Authors porting older mods should check where they clear the backdrop. Claude Code v2.1.319 removed `$.ui.backdrop` in favor of the two theme calls. A call such as `$.ui.backdrop({ id: 'your-backdrop' })` becomes a `$.theme.set` call, and `$.ui.backdrop(undefined)` becomes `$.theme.clear()`, which takes off any mod's backdrop.